`prefix_mismatch_behavior` left unset has an account-age rule on Bedrock and Vertex. Accounts and projects whose first use of Claude on that platform fell on or after August 31, 2026 are subject to the preserved-thinking 400, the error for an edited history before a replayed thinking block. Accounts and projects that started earlier might or might not receive it. The rule concerns models other than Claude Opus 5.6, Claude Sonnet 5.6, Claude Fable 5.2, Claude Mythos 5.2 and Claude Mythos 5.1.